A `deployment_runs` entry links a Claude Managed Agents deployment (beta, used for scheduled agents) to the session that a run created. The latest entry supplies a `session_id`, which leads to the session's Console URL and to its artifacts:

```python
files.list(scope_id=session_id)
```

A run can be produced on demand with `POST /v1/deployments/{id}/run`, so testing does not have to wait for the schedule's first firing. That manual run also serves as the deployment's smoke test.